A report export or a build can take a long time on an MCP server. In Claude Code, jobs of that kind no longer block the session when the server runs the tool call as a task, since the work moves to the background. Anthropic calls this capability MCP tasks and introduced it as a public beta on Nov 6, 2026.